After his company's single sign-on rules blocked a user-approved login, Kofi, a site reliability engineer, creates an organization-level token and plans to store that for his scheduled agent instead.

According to the Sentry triage quickstart in Anthropic's claude-quickstarts repository, the plan fails at the header. An org auth token or internal integration token is the fix that SSO-restricted orgs expect, but it reaches `mcp.sentry.dev` only in this form:

```
Authorization: Sentry-Bearer <token>
```

`Sentry-Bearer` is a fixed scheme of Sentry's hosted MCP server, and no org can change it. The Claude Managed Agents vault cannot send it, because its MCP credential types always use `Authorization: Bearer <token>`. No in-vault workaround exists. Kofi's next stop is "Known limitations" in the quickstart's README, which gives the details and a `sentry-cli` alternative.